# Worked example: an Owner sets up network access for Claude Science on a Team plan

Priya is an Owner on a Claude Team plan. Her researchers run Claude Science code in the virtual machine on their own computers. They want packages from the group's mirror, and they want their code to fetch files from a data website.

She begins with the mirror's addresses. In **Organization settings > Capabilities**, under **Code execution**, she selects **Add** next to **Organization package mirrors**. An Owner on an Enterprise plan would follow the same path. Someone on Pro, Max, or Ultra would instead fill in **Package mirror** under **Your computer**, found in **Science** in the desktop app sidebar or, when that entry is missing, in **Settings > Capabilities**.

Next, still in **Organization settings > Capabilities**, she turns on **Use the internet while making files**, the setting that some accounts name **Allow network egress**. Allowed sites are set to **None**, so she adds the mirror's host.

For the data website, a colleague suggests switching to **All domains**. Priya declines, because in a chat both **All domains** and **Any website** let the virtual machine reach only package sites. They open other sites in a Cowork task, but her team works in chats. She adds the data website by name on the same organization settings page. Adding sites needs Claude desktop app version 19.9903.1 or later.

Her message to the team has three instructions. Each person adds their own login if the mirror asks for one. Everyone restarts the Claude desktop app on each computer, which is the last step of mirror setup. Anyone who needs the data website starts a new chat.